**Why browser calls still run after a desktop call fails**

Suppose Claude issues a desktop click, a desktop keystroke and a browser `navigate` in one turn, and the click fails. The keystroke is skipped because it comes later in the turn and belongs to the toolset that just failed. The `navigate` call isn't skipped, since it belongs to a different toolset. Skipping after a failure is limited to one toolset and one turn. This is how the tool runner behaves in Anthropic's Python and TypeScript SDKs when the beta browser and computer toolsets are passed together in `tools`.